**Our customers rarely ask tidy questions. They write a rambling paragraph about their situation and end with "what should I do?" Can a Claude chatbot cope, or do we have to script replies for all that?**

You don't have to script them. Frequently receiving complex, open-ended queries is one of the reasons Anthropic's customer support agent guide gives for picking Claude over other LLMs.

The guide describes Claude as able to handle a wide range of topics and inquiries without producing scripted responses. It also doesn't require extensive programming of permutations of user utterances, meaning you aren't coding up the many different ways a customer might phrase the same request. If rambling, open-ended messages make up a good share of your inbox, count that as a point in Claude's favor.